`usage.list_cost` on the session object is the figure to trust for what a Claude Managed Agents (beta) session cost at public list rates. Its amount is a whole number of cents in a string, so this value means $1.87:

```json
"list_cost": {
  "amount": "187",
  "currency": "USD"
}
```

Every session thread also has `list_cost` and `active_seconds` in its own `usage`. Those per-thread numbers leave out the session's running-time cost and are rounded independently, so adding them up does not reproduce the session figure exactly.